# Design note: local storage problems that surface as Claude Code login errors

Some Claude Code login failures originate on the user's machine, in the places where the login has to be saved. Anyone supporting developer workstations should plan for two such places.

**The disk under the config directory.** By default Claude Code's config directory is `~/.claude` in the user's home directory, and setting `CLAUDE_CONFIG_DIR` overrides that location. When the disk holding it is full, Claude Code reports `Could not refresh your login: the disk that holds the Claude Code config directory (~/.claude by default), or your disk quota on it, is full`. A free-space check alone can mislead, because the message also appears when space remains but disk quota or inodes have run out. The user should delete their own files on that disk. If the error recurs, deleting a large number of small files is the better cleanup, because a file consumes a single inode whether it is tiny or huge.

**The credential store.** `Couldn't save your login` means the user signed in with claude.ai but Claude Code failed to store the login, leaving it incomplete. On macOS, one cause is the login keychain locking, such as during sleep or idle time, once Claude Code has already read or saved credentials in it in that session.

One variant, `Couldn't save your login. Some saved sign-ins can't be read from your Mac's keychain.`, has an escalation path for when unlocking the keychain doesn't end the failures: run `/logout` or `claude auth logout`, then log in again. Support instructions should warn that this logout also ends the user's sign-ins to MCP servers and plugins.